**Q: We've set environments in a few places for Claude Tag in Slack. Which one does a new channel session actually run on?**

Claude Tag checks six places when a session starts and uses the first environment (the sandbox's setup script, environment variables, and network access level) it finds:

1. The channel's **Environment** setting
2. A workspace channel rule matching the channel's name
3. The workspace's **Environment** setting
4. An all-workspaces channel rule matching the channel's name
5. The **Environment** setting on the **Slack** page
6. The organization's default environment

Steps 2 and 4 are skipped in conversations that don't use rules, such as Slack Connect channels. They're also skipped when the setting a rule would replace is a self-hosted environment that's limited to some members or deleted.